**Q: My prototype works with an API key. Can I use the same setup for the release build?**

The API key is for development, and shipping calls for a different credential. Claude for Foundation Models, the beta Swift package for Apple's Foundation Models framework, splits it by stage.

To ship, you have two options. App Attest (`.appAttest` in the `auth:` parameter) lets you release without a back end, and `.proxied` routes requests through a proxy on your own back end.

To develop without App Attest, use `.apiKey` with a Developer API key created in the Claude Console and scoped to one workspace. You'll need that route in the Simulator, where App Attest doesn't work.